**Design note: one account health standard for a customer success team**

*Goal.* Account health should be tracked every week, not checked only when something breaks, and a red, yellow or green rating should mean the same thing whichever customer success manager (CSM) produced it.

*Base.* The design starts from `/pipeline-review`, a skill in the Sales plugin for Claude Cowork. It scores account health from four inputs: usage, tickets, NPS (Net Promoter Score) and the success plan.

*Customization.* The plugin's version is only a starting point. One CSM runs a task in Cowork, gives feedback based on the team's practices and expertise, and then captures it with this prompt, which allows for either a new skill or an edited one:

```text
Make what we've done in this task so far into a skill, or edit the /pipeline-review skill with my feedback.
```

After a few minutes of conversation, the skill runs with those standards from then on.

*Cadence.* A scheduled task supplies the weekly rhythm. It can be created from Scheduled in the Cowork sidebar or by typing `/schedule` in the prompt:

```text
/schedule Every Monday at 7am, run /pipeline-review for each account in my book and write the summary to the matching health folder under Accounts. Roll up anything red into one digest at the top.
```

Each account in the book (the set of accounts being managed) gets a fresh summary in its health folder, and red accounts are collected in one digest.

*Consistency.* The customized skill holds the usage thresholds, risk rules and summary format. Sharing it with teammates means every CSM scores health the same way across the whole book.